**Teleport creates a local copy**

Teleporting a Claude Code cloud session with `claude --teleport` gives the terminal its own copy of that session. New work you do in the terminal stays local and doesn't appear in the cloud session on claude.ai or in the Claude mobile app. To keep steering from your phone after teleporting, start Remote Control, which lets you reach a local session from a phone or browser, in the local session:

```
/remote-control
```